**Q: I saw something called Genius Council in the Claude marketplace. What is it, and who made it?**

Genius Council is a plugin listed in the Claude marketplace on claude.com, and its author is Lex from SigmaStudioz. It is a tool for decisions: you bring a real decision, the plugin puts it to ten named problem-solving habits, and you get back one call. Those ten habits act as the members of the council that gives the plugin its name. The listing describes that call as one recommendation, delivered with its first step and a tripwire.